**Worked example: dependent-claim and DOE rows in a `/claim-chart` infringement chart**

Anthropic's litigation-legal plugin (repository anthropics/claude-for-legal) includes a `/claim-chart` skill whose Steps 4 and 4.5 share the motto "execute, don't gesture". Its two sample rows show what that requires.

Step 4 tells Claude to write actual rows for the additional limitations of every asserted dependent claim, never a placeholder note. The parent dependency is noted, because the skill treats infringement or invalidity of the dependent as requiring the parent's.

```markdown
| [#] | Element (verbatim) | Accused feature (or prior-art disclosure) | Evidence (pin-cited) | Mapping | State | Verified |
|---|---|---|---|---|---|---|
| 2 [add'l] | "wherein the barb extends at an angle of 15° to 30° from the body axis" | AnchorFast Mini barb angle 18° per [CM-AM-2026-03 Fig. 4 + §2.3] | [CM-AM-2026-03 §2.3] "barb angle 18° ±2°" | literal-construction-dependent | mapped | ☐ |
```

The evidence cell holds a quotation. The skill requires quotes to be character-for-character and unparaphrased, cut at sentence boundaries, with elisions marked.

Step 4.5 adds a paired doctrine of equivalents (DOE) candidacy row in infringement mode. It applies to a `literal` element when the accused feature is structurally similar but not literally identical, or when the literal read turns on a contested construction. An element that reads literally beyond dispute needs no such row.

```markdown
| [#-DOE] | Element | Accused feature | Function-way-result | PH estoppel? | Dedication risk? | State |
|---|---|---|---|---|---|---|
| 1b-DOE | "at least one barb" | three-barb opposing-face array | function: resist withdrawal; way: mechanical engagement with cancellous bone; result: anchor remains seated under tensile load. | [needs-evidence: prosecution history] | [needs-evidence: disclosed-but-unclaimed alternatives in spec] | construction-dependent |
```

A DOE row contains a one-paragraph function-way-result sketch, per-element flags for prosecution history (PH) estoppel and dedication-to-the-public risk, and citations to evidence supporting the equivalent. When accused-product evidence or prosecution history is missing, Claude is to say so and route to `needs-evidence`.